**Side by side: a one-question photo job and a many-question PDF job on the Claude Files API**

Both jobs run on `claude-opus-5-6` through the Python SDK (0.124.0 or later, `client.files`, no beta header), and neither can run on Amazon Bedrock or Google Vertex AI, which lack the Files API.

| | Photo job | Contract job |
|---|---|---|
| Uploads | one, `photo.png` | one, `contract.pdf` |
| Content type in the upload tuple | `"image/png"` | `"application/pdf"` |
| Messages API requests | one | one per question |

The photo job is two calls long: an upload, then a request holding the question and an image block.

```python
image_file = client.files.upload(file=("photo.png", open("photo.png", "rb"), "image/png"))

response = client.messages.create(
    model="claude-opus-5-6",
    max_tokens=16000,
    messages=[{"role": "user", "content": [
        {"type": "text", "text": "What's in this image?"},
        {"type": "image", "source": {"type": "file", "file_id": image_file.id}},
    ]}],
)
```

More questions mean more requests but no more uploads. The contract job stores the PDF first, cites its ID in each independent request, and deletes the file when the list of questions runs out.

```python
uploaded = client.files.upload(file=("contract.pdf", open("contract.pdf", "rb"), "application/pdf"))

questions = ["What are the key terms and conditions?", "What is the termination clause?"]
for question in questions:
    response = client.messages.create(
        model="claude-opus-5-6",
        max_tokens=16000,
        messages=[{"role": "user", "content": [
            {"type": "text", "text": question},
            {"type": "document", "source": {"type": "file", "file_id": uploaded.id}},
        ]}],
    )
    print(next((b.text for b in response.content if b.type == "text"), ""))

client.files.delete(uploaded.id)
```

The `print` line works for either job. Since `response.content` is a list of blocks that each carry a type, the expression tests `b.type == "text"`, yields the text of the first match, and falls back to `""` if nothing matches. The closing `delete` matters because files persist until they are deleted or reach an optional expiry.